**Q: Does the Zoom plugin for Claude have anything on building browser video with Zoom's SDK, and how do I call it up?**

Yes. The partner-built Zoom plugin in Anthropic's knowledge-work-plugins GitHub repository includes a skill named `video-sdk/web`. It gives Claude guidance for developing with the Zoom Video SDK for Web, a JavaScript/TypeScript integration for browser-based video sessions.

The skill is marked `user-invocable: false`, so it is not one you invoke yourself. Its front matter lists five trigger phrases:

```yaml
user-invocable: false
triggers:
  - "video sdk web"
  - "custom video web"
  - "attachvideo"
  - "peer-video-state-change"
  - "web videosdk"
```

Two of those triggers, "attachvideo" and "peer-video-state-change", match a method and an event in the SDK itself.